**Giving Claude context or compaction instructions from a hook in Claude Code**

To hand Claude extra information from a script, print ordinary text and exit 0 in a hook on `SessionStart`, `UserPromptSubmit`, `UserPromptExpansion` or `PostModelSwitch`. Claude Code supplies that text to Claude as context, but it leaves out output that ended in a parse failure, such as a braced block of broken JSON. To shape what the compaction summary contains, write the instructions to stdout from a `PreCompact` hook.